**Why the link between Claude Code and a JetBrains IDE is unencrypted**

A local process that can capture loopback traffic between the Claude Code CLI and a JetBrains IDE can also open the lock file holding the connection's auth token. Encrypting the link with TLS would therefore not stop a local attacker, and the connection uses plain `ws://`. You also can't choose the port, as the operating system assigns an ephemeral one. Both properties belong to the plugin's local MCP server, named `ide`.